After an external key for customer-managed encryption (CMEK) has been created in the Claude Admin API, it has an ID beginning with `ekey_`. Attaching that key to a workspace counts as a workspace update, so the call is made on the workspaces resource and sets `external_key_id`. In the Python SDK, from the August 26, 2026 releases on, it looks like this:

```python
client.beta.organization.workspaces.update(
    "<workspace-id>",
    external_key_id="ekey_...",
)
```